When AWS has to be the only party processing data, the identity of the operator settles the choice between the AWS routes to Claude. Anthropic both operates Claude Platform on AWS and acts as its inference data processor. On the other route, the infrastructure is entirely AWS-controlled and AWS fills both roles. Regulated organizations with that sole-processor requirement, or with a FedRAMP High requirement, should therefore use Claude in Amazon Bedrock.